**Q: I administer Claude Code for my team and two new warnings about managed settings showed up after an update. What triggers them?**

Claude Code 2.1.290 (October 5, 2026) added two such warnings, each with its own trigger.

One appears when a managed settings file is a link that points to a file outside the managed settings folder. Check where the link leads.

The other shows up in `/status` and in doctor. It appears when managed settings ignore sandbox `allowRead` paths or allowed domains that a user configured. If someone's own sandbox read paths or domains seem to have no effect, have them run `/status` and look for this warning.